`workflows.max_agents_per_run`, `workflows.max_live_threads_per_run`, and `workflows.max_open_runs` each produce a different outcome when a dynamic workflow reaches them on a self-hosted Claude Managed Agents server. Exceeding the first, `1000` agents in total by default, ends the run in an error. Exceeding the second, `64` agents at once by default, makes the additional agents wait. Reaching the third, `10` open runs per session, causes the server to refuse a new run, and `10` is also that setting's maximum.